**Adding a feature that Claude Code doesn't have**

During long refactoring sessions, a game developer named Tomasz jots down on paper how full his context seems after each request, hoping to spot a pattern. He would rather see a chart of it inside Claude Code.

A feature of his own is what a mod is for. A mod is a Claude Code plugin, made of JavaScript or TypeScript event handlers, that adds things such as panes, commands, and tool call rules. For Tomasz, the fitting piece is a pane that charts how full the context is after each request. To get it, he can describe the pane in a Claude Code session so that Claude writes the mod, write the code himself, or install a mod from an author and marketplace he trusts. Trust matters because a mod runs with his permissions.